Playlist descriptions for a music streaming service will come from Claude in Microsoft Foundry. Two engineers disagree: one believes that running on Azure takes Anthropic's terms out of the picture, and the other believes that zero retention can be had only when Anthropic does the hosting.

Neither is right. Foundry offers Claude under two hosting options, named Hosted on Azure and Hosted on Anthropic. Anthropic's data use terms apply to calls under each of them, and Microsoft's terms also apply to the service's use of Foundry.

Legacy zero data retention (Legacy ZDR), one of Anthropic's data handling arrangements, is likewise available under both options. It goes to eligible customers who request it through their Anthropic account team or Microsoft seller, and Anthropic must approve it. It remains off until Anthropic enables it for the Azure subscription.